**Containers that fill up by the afternoon**

Yuki operates a support-desk agent for a bicycle rental chain on the self-hosted Claude Agent SDK. Conversations stay open all day. Containers look comfortable in the morning and run short of RAM later, so she restarts them by hand whenever a graph climbs.

Memory growth over long sessions is a known limitation of the Agent SDK. Each session runs in its own `claude` CLI subprocess, and memory usage grows with session length and tool activity. The remedy is to cap session length or recycle subprocesses periodically, as a planned part of the deployment.

To size hosts, Yuki runs a representative session to her target length under expected tool load, records peak RSS, and applies this formula:

```text
agents per host = (host RAM - overhead) / (per-session RAM ceiling)
```